The International Rescue Committee's Claude-built dashboards made multi-month trend analysis possible, which could not be done when data was reviewed one month at a time. That analysis caught an early spike in respiratory infections in February 2026, with more than 25,000 pneumonia cases in a single month. The finding informed the organization's staffing and supply planning.